Anglers ask an outdoor-gear retailer's assistant what a fishing license costs and which species are in season. It answers at once, with figures that have since changed, even though a search tool is connected.

On chat and knowledge-work tasks, Claude Sonnet 5.5 sometimes relies on its training knowledge when a web search would catch updated details, such as what is allowed, required, or charged. Research and support products, whose answers depend on current details, are affected most.

The repair has two steps in order. First, the developer searches the prompt for wording that discourages tools, like "minimize tool calls" or "only use tools when strictly necessary," and removes it. Second, because this product gives the model a search tool, the system prompt tells Claude Sonnet 5.5 to use it for specifics that may have changed since training.